An amateur football league uses an agent on Claude Managed Agents (beta) to draw up season fixtures. Its developer wrote a watchdog that sends an alert whenever a minute passes with no fresh spending figures on the session stream, and it fires during perfectly healthy runs.

The watchdog assumes a schedule that doesn't exist. The `session.usage` event, which carries the session's cumulative usage snapshot, follows idle transitions and not a timer. It is emitted in two situations:

* Immediately before the session goes idle, whatever the stop reason.
* When a thread pauses at a session budget, the spend cap that can be set on a session.

A gap between `session.usage` events while the agent is working is therefore expected. The developer should drop the timeout and log the totals when the event arrives, knowing that one precedes each move to idle.